# The `user.id` attribute on Claude API spans

`user.id` is a string attribute that holds your end user's ID on OpenTelemetry spans from the Claude API. It is set only if you send the ID in the request's W3C `baggage` header. The value then appears on the API span for that request and on the API spans beneath it, with an exception for turns.

**Warning:** do not use an email address in this value. The API protects user privacy by dropping any `user.id` that contains one.